Code that asks the `anthropic` Python SDK for raw responses needs two checks when it moves from 0.x to 1.x. First, review every call made through `with_raw_response`. Second, find imports and type annotations that name a response class which 1.x removed, such as the annotation on this parameter:

```python
def handle(response: LegacyAPIResponse): ...
```

A type checker such as `pyright` or `mypy` is a useful cross-check once 1.x is installed. The removed class is `LegacyAPIResponse`, and the string `_legacy_response` also points to code that depends on it.